Duplicate-casing headers, meaning one header name spelled in two casings so that both lines get sent, stop working that way in the `anthropic` Python SDK 1.x. Names are now matched case-insensitively, so the later entry replaces the earlier one. Code upgrading from 0.x that relied on both lines should send one comma-joined value.

```python
# Before: relied on both lines being sent
client.with_options(default_headers={"X-Tag": "a", "x-tag": "b"})

# After
client.with_options(default_headers={"X-Tag": "a,b"})
```